**Filesystem (MCP reference server)**

Filesystem is one of the current official Model Context Protocol (MCP) reference servers. It provides secure file operations, and its access controls are configurable. As an MCP server, it is a way for a Large Language Model (LLM) to work with files. The code for Filesystem is in the `modelcontextprotocol/servers` GitHub repository, in the `src/filesystem` folder.